**Q: Who executes a dynamic workflow in Claude Managed Agents, and where do its agents come from? I assumed my app had to host the orchestration loop.**

Your app doesn't host it. The session's agent writes the workflow, a program that runs many agents in phases and combines their results. The server then executes that program in the background as one workflow run.

The agents come from either of two places: the workflow defines them itself, or it picks them from a list that you provide.

For visibility, you follow the run phase by phase, and you can read each of its threads. Claude Managed Agents is in beta. The `multiagent_20261001` type, which enables workflows by default, isn't available on Amazon Bedrock.